A mobile developer building an iPhone app keeps switching between her Code session in Claude Desktop and a separate window to see the app running, pasting screenshots back for Claude. She asks her administrator whether the simulated phone can appear inside Code. The company uses a third-party (3P) deployment.

It can, through `iosSimulatorEnabled`, a 3P setting that Claude Desktop v19.9903.0 (2026-12-10) added. The setting shows the iOS Simulator in Code. It is off by default, so the administrator has to turn it on, and it requires macOS 15 or later with Xcode.

One point deserves attention before enabling it: Claude's simulator tools run outside Code's sandbox. The administrator weighs that, confirms that the developer's Mac runs macOS 15 or later with Xcode installed, and then turns on `iosSimulatorEnabled`.